**Upgrading an older Java build before tracing Claude requests**

A Java project has called Claude for some time, and its build file names an Anthropic SDK release older than 3.27.0. To set up OpenTelemetry spans for those calls, the team raises the dependency to at least 3.27.0. With Maven, that means `3.27.0` as the version, `com.anthropic` as the groupId and `anthropic-java` as the artifactId. With Gradle, the updated line is:

```kotlin
implementation("com.anthropic:anthropic-java:3.27.0")
```

The dependency being updated is the Anthropic Java SDK, `com.anthropic:anthropic-java`.